**Reading a child organization's Plugins with a parent-wide key**

Listing the Plugins of a different organization than the key's own requires a key created for all of a parent organization's linked organizations, with the `read:org_audit` or `read:compliance_org_data` scope. Such a key can name a child of that parent by UUID or by `org_`-prefixed ID. Other keys are confined to naming their own organization, and a key that has no organization of its own has to name one on every request. The parameter is `organization_id` on the Claude API's List Plugins endpoint, `GET /v1/organizations/plugins`, limited to Claude Enterprise and unavailable with HIPAA readiness enabled.